"I'll click through now and fix anything wrong tomorrow," says the admin at a freight-invoice auditing startup, who treats every setup wizard this way. The habit is risky when preparing to offer Enterprise Frontier Safeguards (EFS) to customers on Claude Platform. In the Verification Portal (portal.anthropic.com), three decisions are hard or impossible to take back:

- **Customer use:** after choosing it, the company can't switch back by itself.
- **Internal organization:** the EFS card's setup steps can create or link the organization for the company's own Claude use, and the link is permanent.
- **PHI:** confirming that an organization doesn't process protected health information rules out HIPAA readiness for that organization. An organization that does process PHI doesn't get EFS.

The startup should agree on all three answers before the Organization Admin begins the card's steps.